Keyboard-first developer Noor likes a Claude Code mod in the terminal, but in VS Code its shortcut keys do nothing and its pane sometimes doesn't take the cursor when it opens.

The Claude Code VS Code extension panel handles input differently. A mod's buttons have no hotkeys there; Noor clicks a button, or presses Enter on it once it has focus.

Focus is also conditional. A mod may request it when opening a pane:

```javascript
await $.ui.open({ id: 'tasks', focus: true })
```

The panel honors that request only when three things are true together: the panel itself has focus, Claude is idle with no question waiting, and the prompt box is empty. Half-typed text in the prompt box, for instance, means the request is not granted.